**Screening grant applicants without reading every lookup**

A scholarship fund's agent on the Claude API lists applicants, fetches each one's record, checks a deadline field, and keeps the few who qualify. Nobody needs the discarded records, but each one passes through Claude's context and is billed as input.

Programmatic tool calling fits this shape of work. It runs the chain of tool calls from code, so intermediate results stay outside the context and only the filtered result, here the list of qualifying applicants, enters it. The condition for using it is that the intermediates don't matter; this fund's pass-or-fail deadline check meets it.

The feature's documentation reports 24% fewer input tokens on agentic search benchmarks, together with a higher score. That number is directional for any other workload, so the fund's developer should compare cost and accuracy per completed screening on the project's own eval.